**Channel only**, one value of Claude Tag's **How should Claude work in channels with guests** setting, rules out federated connections in a channel shared across workspaces in an Enterprise Grid but not with another company. Claude can't use them there with or without a guest, even from a bundle attached directly to the channel. A channel created at the Enterprise Grid organization level counts as shared across workspaces, even if it appears in only one.